A game studio is porting a ten-year-old engine to a new rendering library. The developer's coding agent has to hold many source files in view at once, write lengthy patches, and keep going through a long chain of steps. The studio also hasn't settled on a cloud vendor.

Claude Opus 5.5 matches that workload. It launched on September 22, 2026 as a model for long-running agentic coding and knowledge work, with a 1M token context window and 128k max output tokens. Requests select it by ID:

```json
"model": "claude-opus-5-5"
```

The vendor decision can stay open, because the launch covered five places: the Claude API, Claude in Amazon Bedrock, Claude Platform on AWS, Claude Models on Google Cloud (Google managed), and Claude in Microsoft Foundry. The ID shown is the one announced with the model.